**Where the Claude Code Base Action repository gets its contents**

Anyone reading the repository of the Claude Code Base Action, the thin wrapper that installs and runs Claude Code in GitHub Actions workflows, is looking at a copy. Its contents are mirrored automatically from one directory, `base-action`, inside the anthropics/claude-code-action repository on GitHub. The notice declaring this mirror status is kept in anthropics/claude-code-action at the path `base-action/MIRROR_DISCLAIMER.md`.